**Q: I've worked in retail operations for years, and I always assumed supplier chasing stayed manual because nobody built the right dashboard. Is that how the Duvo case study sees it?**

A: No. Anthropic's case study on Duvo, a startup that builds operations agents on Claude, says the blocker isn't a missing dashboard. The work spans systems that don't connect, and no two companies use the same stack. Traditional automation stalls because there are no clean APIs, the IT backlog is years long, and every exception requires judgment. Marek Paris, Duvo's co-founder and CPTO, put it this way: "The reason no one has automated these processes before is that the work crosses too many systems."